The compiler rejects `AccessToken: newToken` in the token-renewal job of a library's book-club announcer, although the same line works where the Go service first saves a Slack login.

The cause is a type difference in the Claude Managed Agents Go SDK. A credential in a vault (the store for MCP server logins) is created with plain-string tokens, but the params for rotating it wrap them in `anthropic.String`. The value set as `OfMCPOAuth` in the beta call `client.Beta.Vaults.Credentials.Update` looks like this:

```go
oauth := &anthropic.BetaManagedAgentsMCPOAuthUpdateParams{
    AccessToken: anthropic.String("xoxp-new-..."),
    ExpiresAt:   anthropic.Time(time.Date(2026, time.May, 15, 0, 0, 0, 0, time.UTC)),
    Refresh: anthropic.BetaManagedAgentsMCPOAuthRefreshUpdateParams{
        RefreshToken: anthropic.String("xoxe-1-new-..."),
    },
}
```

Both the access token and the refresh token take the wrapper. `ExpiresAt` uses `anthropic.Time` on create and on update. The nested type changes too: `BetaManagedAgentsMCPOAuthRefreshUpdateParams` replaces the create-side `BetaManagedAgentsMCPOAuthRefreshParams`.